Two data handling statuses describe the Claude API's citations feature, which ties Claude's claims to exact document passages. It is eligible for zero data retention, where restrictions apply to Covered Models, and it is also eligible for HIPAA readiness. Both statuses are stated for a specific endpoint, the one that serves Messages API requests: `/v1/messages`.